**Branching off a side task with everything Claude already knows**

*Q: Hi! New here. I spent an hour explaining my project to Claude Code, and now I'd like it to look into a second problem without me re-explaining it all or derailing what we're doing. Is there a way to sort of clone the chat?*

A: Yes, and Claude Code calls it a fork. A fork is a copy of the conversation up to this point that goes off to handle separate work, so your hour of explanation comes along with it. It can run in either of two forms. As a subagent, the fork does the work and returns its result to your original conversation. As a separate session, it continues on its own. For a side investigation whose answer you need in the main thread, the subagent form fits.